A sports-statistics bot alters its tool definitions between turns as the user moves from football to cricket, and the change doesn't go through. The developer never configured anything that would lock the request.

The lock comes from a default. Where message threads are available, the Claude API's SDK tool runner (beta) uses one, and on a thread the system prompt, the tools, and the fixed parameters can't be edited. Creating the runner without a thread lifts this limit.

A second obstacle is independent of threads. On models with preserved thinking, editing the system prompt, the tools, or an earlier message invalidates the thinking blocks after it, and the next request can get a 400 error. Avoiding edits to anything the runner already sent sidesteps both problems.